**Q: Which `introspect` calls give me readable vs. writable fields in the TRES MCP, for org and platform settings?**

Four calls cover it, according to the tres-settings-management skill in the TRES Finance plugin for Claude Code. The `introspect` tool discovers schema fields and their types:

```
introspect("OrganizationSettingsObjectType")
introspect("setOrganizationSettings")
introspect("PlatformSettingsObjectType")
introspect("setPlatformSettings")
```

`OrganizationSettingsObjectType` lists all readable org settings, and `setOrganizationSettings` lists all writable org settings with descriptions. On the platform side, `PlatformSettingsObjectType` lists all readable platform settings, and `setPlatformSettings` lists all writable platform settings with descriptions. The two names ending in `ObjectType` cover the readable fields, while the two names starting with `set` cover the writable ones.